**Q: I'm about to name my first Claude Code plugin. Can I just call it "Deploy Tools", or are there rules?**

Not in the `name` field. In a Claude Code plugin manifest (`.claude-plugin/plugin.json`), `name` is the plugin's identifier, and it should be kebab-case, such as `deploy-tools`. It can't be empty, and it can't contain spaces, `@`, `:`, path separators, control characters, or bidirectional-formatting characters. "Deploy Tools" fails because of the space.

```json
{
  "name": "deploy-tools"
}
```

The identifier matters beyond the manifest, because Claude Code uses it as the namespace for every component the plugin ships. An agent called `reviewer` inside the `deploy-tools` plugin shows up as `deploy-tools:reviewer`. If you want a label with spaces and capitals in the UI, put it in the separate `displayName` field.